An IT administrator, Gareth, builds a report that puts each remote Claude session's transcript under a heading with the user's email address. The transcripts load, but the email column is empty in every row, and he suspects a permissions problem.

Nothing is wrong with his key. The Compliance API endpoint `GET /v1/compliance/apps/sessions/remote/{claude_remote_session_id}/messages` does embed the session's metadata under `session`, next to the paginated `data` array of messages. Two of those metadata fields, however, are always null on this endpoint: `session.user.email_address` and `session.started_by_user`.

To fill his report, Gareth reads both values from the Compliance API's remote sessions list endpoint and combines them with the transcripts he fetches from the messages endpoint. Calling the messages endpoint again, or with other parameters, will not populate them.